A data scientist on a Mac wants a sandboxed tool to read her project but nothing else under the users' home folders. Inside the project, her `.env` files must stay hidden too.

Read access in Anthropic Sandbox Runtime (`srt`) follows a deny-then-allow pattern. Reads are allowed everywhere by default. She can deny a broad region such as `/Users` and then re-allow a specific path within it such as `.`, because `allowRead` takes precedence over `denyRead`. One exception protects her secrets: a `denyRead` entry that is more specific than the `allowRead` region it falls inside still stays denied. So `"**/.env"` or `"./secrets"` remains blocked under `allowRead: ["."]`:

```json
{
  "filesystem": {
    "denyRead": ["/Users", "**/.env"],
    "allowRead": ["."]
  }
}
```